**Q: Before I click approve on anything: why is Slack showing "Unapproved permissions requested" for the Claude app we use with Claude Tag, and how do I know what I'd be granting?**

Slack shows that message because the permissions the Claude app requests have changed since your workspace approved it, and Slack requires a fresh approval for the additions. You can review exactly what you're granting before you approve, since the consent screen lists each permission being added. To see it, open Claude for Slack (https://claude.com/claude-for-slack) and click **Add to Slack**. The approval is limited in reach: it applies only to the Claude app already installed in your workspace. A Slack workspace admin is the person who gives it.